The CLI sign-in method authenticates calls to the Claude API through `ant`, the platform's command-line tool. It is intended for code that you run on your own computer while you work. Requests made this way act as you, and their scope is a single workspace in your Claude Console organization. The sign-in starts with one command:

```bash
ant auth login
```